A protein engineer is choosing a scoring pipeline and asks which proteins already known to stick to her target it actually recognises.

For PD-L1, Binder Gauntlet's back-test in `backtests.md` (Anthropic's anthropics/life-sciences repository) reports "all three", the mean ipSAE interface confidence of fast ESMFold2, full ESMFold2 with alignment and Protenix with alignment. Avelumab's variable region (Fv), made single-chain, scored 0.83 in heavy–linker–light order and 0.82 in light–linker–heavy order. The de novo binder DBL2_02 scored 0.81, and BMS-936559's Fv scored 0.64 and 0.68. The other de novo binder, DBL1_03, reached only 0.34, because the programs disagreed: 0.02 on fast ESMFold2, 0.66 on full ESMFold2 and 0.33 on Protenix. All of these are computed confidences, not binding measurements.